**A code reviewer flagged `claude-haiku-4-5` in my pull request as "not pinned". It has the version number right there, so what's the objection?**

Your reviewer is right. On the Claude API, the Claude 4.5 models have short aliases alongside their dated model IDs, and `claude-haiku-4-5` is one of them. An alias resolves to the most recent dated snapshot for its minor version, here 4.5, so the version number limits where it can point without fixing a single snapshot.

Anthropic's guarantee that the underlying model stays constant applies to model IDs and excludes these aliases. To pin Claude Haiku 4.5, write `claude-haiku-4-5-20251001`. The objection wouldn't apply to `claude-sonnet-4-6`, since dateless IDs from the 4.6 generation onward are pinned snapshots.